**Q: My Managed Agents agent can run shell commands and change files. In Terraform, where do I control whether those calls go through on their own or need a confirmation?**

Set `permission_policy` on the tool. In the `anthropic_beta_agent` resource of the Anthropic Terraform provider, the `bash` and `edit` blocks under `tools.agent_toolset_20260401.configs` each have this optional attribute. It controls whether calls to that tool are auto-approved or require confirmation. Its options are `always_allow`, `always_ask` and `auto`, and each is written as an empty block. Because the policy sits on the individual tool, `bash` and `edit` can differ:

```terraform
tools = [{
  agent_toolset_20260401 = {
    configs = [
      { bash = { permission_policy = { always_ask = {} } } },
      { edit = { permission_policy = { always_allow = {} } } }
    ]
  }
}]
```